**Q: With MCP Enterprise-Managed Authorization there's no per-server consent prompt, so how does my authorization server figure out who the employee is and what they're allowed to touch?**

The answer is in the token's claims. The MCP client presents an ID-JAG (Identity Assertion JWT Authorization Grant) issued by the enterprise identity provider (IdP). That token carries claims, namely scope and resource information, which your MCP Authorization Server uses to determine who the employee is and what the employee can access. Mapping those IdP claims to permissions is your server's responsibility: you define its authorization logic based on them.